**Scrolling in Claude Code's fullscreen view flies past everything on my trackpad, yet on my other machine it crawls. Can I tune it?**

`CLAUDE_CODE_SCROLL_SPEED` is the mouse wheel scroll multiplier for fullscreen rendering. Any positive value up to 20 is accepted, and fractions below 1 are allowed.

Where the terminal already amplifies wheel events, slow the accelerated scrolling down:

```bash
export CLAUDE_CODE_SCROLL_SPEED=0.5
```

Where the terminal sends a single unamplified wheel event per notch, `3` matches `vim`:

```bash
export CLAUDE_CODE_SCROLL_SPEED=3
```

The JetBrains IDE terminal is an exception. Claude Code handles scrolling its own way there and ignores the variable.